A volunteer who maintains a popular parsing library opens her inbox to find near-identical bug reports, most marked urgent, and she has begun skimming past them.

Anthropic's guide "Using LLMs to secure source code" calls this alert fatigue and points to proper triage by those submitting findings as the way to help prevent it. Verification confirms that a finding is exploitable; triage assesses patching priority. Previously the engineer who found a bug also triaged it, but with models "capable of finding a hundred candidates before lunch", the guide says triage has become the bottleneck.

Too many duplicated or severity-inflated bugs may make product engineers stop reading reports, including those needing immediate patching. Open source maintainers are especially likely to be overwhelmed by untriaged findings, since they receive reports from many different users who rely on their software.